Claude Fable 5.2 and Claude Mythos 5.2 have their own set of prompting patterns from Anthropic, separate from the techniques that apply across all current Claude models. The patterns address ten topics: effort, early stopping, approvals, code ownership, progress updates, subagents, caution that builds up, prompts and harnesses designed for earlier models, final reports, and refusals. Effort here means the setting for how much the model thinks, and early stopping means a turn that ends before the work is done.